Freelancer Noor hops between six client repositories a week and has been copying the same paragraph about her code styling habits and tooling shortcuts into each one. Her clients have no use for it.

Claude Code's user instructions solve this with a single file. They are a CLAUDE.md, a markdown file of persistent instructions, that holds personal preferences for all projects and applies only to her. The file lives at:

```
~/.claude/CLAUDE.md
```

If Noor has set `CLAUDE_CONFIG_DIR` to a directory, the user instructions are the `CLAUDE.md` in that directory. She writes her styling preferences and shortcuts there once and removes the copies from the client repositories. In load order, user instructions come after any managed policy file and before a project's own instructions.